Each Investigational New Drug (IND) safety report has two content requirements tied to earlier reports under 21 CFR 312.32(c)(1). The sponsor must identify all IND safety reports previously submitted to FDA concerning a similar suspected adverse reaction. It must also analyze the significance of the suspected adverse reaction in light of previous, similar reports or any other relevant information. The regulation is quoted in the FDA clinical protocol template of Anthropic's clinical-trial-protocol skill.